Who decides how Claude behaves in a university's admissions Slack channels: the Terraform files that the platform team maintains, or whichever administrator clicked last? The team wants the files to win, without taking down the automation itself.

Claude Tag read-only mode serves this purpose. It is an organization setting that restricts the manual changes people can make to Claude Tag in claude.ai and in Slack. The goal is for the pipeline, meaning the scripts or Terraform configuration that call the Claude Tag API, to be the main source of Claude's settings.

The mode blocks most manual changes, but not every one. People can still edit what a Claude Tag Bundle holds, for instance; Bundles give Claude access to things such as repositories. The Claude Tag API is in beta and limited to Claude Enterprise organizations.